**Audit notes: reading the Secrets of a two-cluster Claude Enterprise MCP tunnel**

An operator audits an MCP tunnel in Claude Enterprise that was deployed with the Helm chart on two clusters under the name `mcp-tunnel`. Each deployment of the tunnel stack is called an install. She runs this command once in each cluster context:

```bash
kubectl -n mcp-tunnel get secrets
```

Both clusters list three of the tunnel's Secrets:

| Secret | What it holds |
| --- | --- |
| `mcp-tunnel` | Certificate authority (CA) and server certificate, stored by setup |
| `tunnel-connect` | Connect token |
| `tunnel-setup` | Setup token |

Neither lists `tunnel-ca`, the Secret for your own CA. A Secret's name changes when a connect token or your own CA is replaced, so she also reads the remaining names.

**Finding 1: connect tokens.** The team's records show that an Owner issued a different token to each cluster. This matches the best practice, since revoking the token of one install then keeps the other install connected. No action is needed.

**Finding 2: CAs.** Each cluster has its own setup token, so the pair added two CAs. Two is all that a tunnel can hold, which means that this tunnel has no room left for a CA replacement. She flags the finding and notes the recommended layout for clusters: the team's own CA, shared between them.

**Caution for the follow-up.** A revoked CA makes requests fail immediately on any install that still uses it, until an Owner adds it again or the team replaces it.

**References attached to the audit.** She cites the Configuration reference for chart values and proxy settings, and the Limits and credentials reference for how long credentials last and what their maximums are.